A scripting assistant inside a CAD package writes automation code for mechanical engineers. It asks for confirmation before each file edit, and its makers want strong results without runaway token use.

For a coding product on Claude Opus 4.8, three choices maximize performance and token efficiency together. Set effort, the parameter that trades intelligence against token spend, to `xhigh` or `high`. Add autonomous features such as an auto mode. Reduce how many human interactions the product demands, because Claude Opus 4.8 reasons more after user turns.

Fewer check-ins make the opening message matter more: the first human turn should specify the task, the intent, and the relevant constraints. The product's start screen could gather them like this:

```text
Task: export every sheet-metal part as a flat pattern.
Intent: the laser shop cuts directly from these files.
Constraints: keep part numbers as filenames; skip purchased parts.
```